An administrator opens a tunnel under **Organization settings > Tunnels** in Claude Enterprise and finds neither a banner nor a **Connect tokens** section. The organization lacks access to MCP tunnels, so the next moves are to request it from the account team and look at the page once more. The absent section is also one of the marks, along with a **Beta token** or **Beta** badge, of a tunnel that needs the "Upgrading from research preview" checks before any upgrade: a research preview tunnel in claude.ai.